**When an IAM role replaces Organization Admin**

Someone who opens the Claude Console from Google Cloud to use Claude Models on Google Cloud (Anthropic managed) can follow the Claude Platform checklist for customer-managed encryption keys (CMEK) with Google Cloud KMS, along with the items that name no product, like Access Transparency approval. One line of that checklist reads differently. Where Claude Platform calls for an Organization Admin, this product calls for the IAM role `roles/claude.admin`.